# Support thread: "I never asked for 5-minute caching"

**Developer:** Our data-analysis bot calls the Claude API with code execution. All of our `cache_control` markers have a 1-hour TTL, yet `usage` shows a nonzero `cache_creation.ephemeral_5m_input_tokens`. Is our TTL being ignored?

**Support:** Your markers aren't the cause. Code execution is a server tool, and in a request with prompt caching enabled, the API adds a breakpoint of its own on each server tool result before it starts the next iteration of the agentic loop. That breakpoint is fixed at the default 5-minute TTL regardless of what your markers say, and its writes are counted in the field you found.

**Developer:** What do we get from it?

**Support:** One request can loop several times as Claude uses server tools, and the prefix gets longer each time. With the extra breakpoint, later iterations read that prefix from cache and skip reprocessing it. It depends on your own markers, though: a request with zero `cache_control` markers gets no automatic breakpoint.

**Developer:** We plan to let users switch on web search halfway through a chat. Same behavior?

**Support:** Web search results get the same automatic breakpoint, but the switch itself has two costs. Turning web search on or off invalidates the system and messages caches, as does toggling citations. And on models with preserved thinking, adding the web search tool counts as editing the tools, which invalidates the thinking blocks that come after the edit. Sending those blocks back can return a 400 error. On those models, change tools by appending a message.